Field geologist Annika returns from six weeks at a remote site and finds she can't get into the personal Claude account she opened with her work email. Her inbox holds a notice, now more than a month old, asking her to move to the company's workspace.

While she was away, her employer ran a domain claim, the Claude Enterprise feature that migrates personal Free, Pro and Max accounts on a verified domain. People have 30 days to choose between merging their content and joining fresh. At the deadline, any personal accounts that haven't been migrated are deactivated.

Because Annika made no choice, she is given a fresh Enterprise account by default and her data is emailed to her. Her personal account is no longer accessible. To sign in to the Enterprise workspace she must be in the company's identity provider (IdP); if she isn't, IT needs to add her.